**"Loop engineering: Getting started with loops"**

"Loop engineering: Getting started with loops" is an Anthropic article from June 30, 2026. It described how the Claude Code team defines agentic loops and offered practical guidance on a progression through four kinds of loop. That progression begins with turn-based loops and continues to goal-based, time-based and proactive loops. The article also covered when to use each kind.